**BlackRock Advisor Center: portfolio analytics inside Claude**

BlackRock Advisor Center is a connector offered through the Claude marketplace on claude.com. It is aimed at financial advisors, and its listing sums up the purpose in one line: "Build, analyze, and compare portfolios for advisors." The connector works by bringing insights and analytics from Advisor Center 360° into Claude.

Four broad activities appear in the listing's description. An advisor can review a portfolio, see what drives its risk, evaluate its concentration and cost, and explore changes to it. Those changes may draw on six kinds of investment: ETFs (exchange-traded funds), mutual funds, individual bonds, SMAs (separately managed accounts), model portfolios, and alternatives.

Analysis of a portfolio covers five dimensions, namely asset allocation, exposures, expenses, risk factors, and concentration. A related capability explains where risk comes from, and the listing says that it does so at four levels: holdings, asset classes, sectors, and factors. One suggested prompt asks both halves of the question together: "What's driving the risk in this portfolio, and which holdings contribute most?"

The listing also defines the roles of the advisor and the connector. It states that "All analysis is advisor driven." The advisor supplies the questions and the context about the client, and the connector returns what the listing calls objective portfolio insights and analytics. Investment advice falls outside its scope, and the connector neither recommends trades nor places them.